**What a new Claude Code cloud environment can reach**

Sessions in a freshly created Claude Code cloud environment can connect to package registries and other allowlisted domains without any configuration. This comes from the starting value of the environment's network access level, the one per-environment setting for outbound connections: **Limited**, with **Allow package managers** already checked. If the organization has the unified HIPAA configuration applied, consult the network access guidance for that configuration before relying on this behavior.